**Three agents, one indistinguishable name**

The observability administrator at a logistics firm, Zanele, receives telemetry from three teams' agents: routing, invoicing and customer email. All are built on the Claude Agent SDK and export to one shared OpenTelemetry collector. Her service list shows a single entry for them, and she cannot say which agent drove a spike in token use.

The shared label is the default. The Agent SDK runs the Claude Code CLI, which reports `service.name` as `claude-code` unless told otherwise. When several agents are running, or when the SDK runs alongside other services that export to the same collector, the fix is to override the service name and add resource attributes, the key-value labels applied to every span, metric and event.

Zanele asks each team to set a distinct `OTEL_SERVICE_NAME` and to add `OTEL_RESOURCE_ATTRIBUTES`. She can then filter by agent in the backend.